**Forum answer: "How can my colleague watch the delegated agents from her own laptop?"**

*Question.* I run a multiagent Claude Managed Agents session, where one agent delegates work to others. I have the viewer open through `ant beta:sessions connect --web`. My colleague works in the same workspace and wants to see what the delegated agents are doing. Can she connect to the viewer my machine is serving?

*Answer.* She can't reach it. `--web` starts a server on `127.0.0.1` that accepts no connections from other machines, and it runs until you press Ctrl+C. The page in your browser talks only to your local `ant` process. That process makes the API requests, and your credentials stay inside the CLI.

Give her the session ID and let her run the command on her laptop. She can take the ID from you, since it's in the create response, or look it up in the Claude Console or with `ant beta:sessions list`.

```bash
ant beta:sessions connect sesn_011CZkZAtmR3yMPDzynEDxu7 --web
```

She should keep `--web` for what she wants to see. The command has two modes: a terminal view by default, which needs an interactive terminal, and the Console's session viewer in a browser. The browser viewer follows every thread of a multiagent session. The terminal view follows only the primary thread. That thread does contain the messages the session's agent exchanges with the agents it delegates to, but the other threads appear only in the browser viewer.

Choosing the browser costs her no ability to step in. In both modes she can send messages, interrupt the agent, and allow or deny tool calls. If she ever works from a machine with no browser, the terminal view is the mode available to her there.